A hospitality group's HR manager wants to know whether an event coordinator counts as a contractor. The coordinator began working last Tuesday, and the manager assumes a few days make no difference.

They do under the worker-classification skill in the employment-legal plugin (Anthropic's claude-for-legal GitHub repository). The skill has a prospective-only hard gate, a check that runs before its Step 1 intake. It tells Claude to ask first: "Has this work already started?" The question covers any period of time, whether days, weeks, months or years.

If the engagement already exists in any form, for any duration, Claude is told to stop, output a block headed "Out of scope — existing arrangement" and wait for a response. The manager's case falls there. If the answer had been no, with the work not yet begun, Claude would proceed to load context.